**Hi all, first week on our Compliance API sync. One of the organizations in our saved list started answering "does not exist or the requester is not authorized to access it." How do I work out what happened to it?**

Start with the list endpoint that corresponds to the resource, here List organizations, and check whether your `org_uuid` still appears. Then reconcile the ID against recent organization activities in the Activity Feed, the Compliance API's record of activities. An organization can be unlinked from the parent tree, after which your key can no longer read it and you get this 404 `not_found_error`.

The same two steps apply to a 404 on a `role_id` or `group_id`: verify against the matching list endpoint, then compare with recent role or group activities, since both can be deleted.